A recruiting agency's Claude Enterprise MCP tunnel lists two certificate authorities (CAs): the lost one and the one setup added. An Owner asks the engineer when the old entry can go and how to be sure of picking the right one.

Revoke the old CA only after the tool call test passes, and use the procedure for revoking an unused certificate. List the CA fingerprint of every install of the tunnel, including stopped ones, and add any old CA that a proxy might still serve. The Owner compares that list with the unrevoked CAs under **Certificates**. The old CA is the one missing from the list. If each CA is listed, revoke nothing.

Revoking a CA makes requests fail immediately on any install still using it. Research preview tunnels in claude.ai require release 3.0.0 or later here.